# Design note: who starts an action in a Claude interactive connector

An interactive connector places a connected service's app inside a Claude conversation. An action in that service can start with Claude or with the app, and approval works differently along three paths.

**Path 1: Claude uses one of the connector's tools.** The user's settings decide when Claude asks. Someone who wants to approve every use personally needs two settings together: the tool's permission left at **Needs approval**, and the conversation's permission mode set to **Manual**. On claude.ai and in the Claude desktop app, the message box button that displays **Manual** or **Auto** opens the **Permission mode** menu. In Claude for iOS and Android, the route is **+**, then the **Permission** row, then **Manually approve** for **Manual** (or **Automatically approve** for **Auto**).

**Path 2: the app uses a tool.** An app can call its own connector's tools with no prompt, such as when the user selects something in it. The limit is the access that the user allowed at the time of connecting the connector. Since the service can change immediately, the user should check what a button does before selecting it, with the same care as on the service's own site.

**Path 3: the app sends Claude a message.** Claude acts on such a message only with the user's agreement, which takes one of two forms: allowing the message, or sending it personally from the message box. Selecting **Always allow** for an app's messages extends that agreement, so Claude can act on later messages without asking. A user who wants the question back changes this under the connector's tool permissions.